`Anthropic::Models::Beta::beta_message_param` is the beta form of the RBS alias `Anthropic::Models::message_param` in v2 of the Claude API Ruby SDK (API version `2026-10-21`). The alias used to describe the hash form of a message and now stands for the union of the three role classes: user, assistant, and system. Use it in RBS signatures in place of `Anthropic::MessageParam`, because a value with that type has no `role` or `content`.